A colleague told Tom, a high school chemistry teacher, that Claude now handles quick questions and longer jobs in one place. Tom searched his settings for a label confirming that he has this and came away unsure.

The thing to look at is the message box. The feature is the unified Claude experience, where chat and Claude Cowork share one conversation. After opening Claude, Tom checks whether the message box shows **Chat** and **Cowork** options. If both are available, the unified experience hasn't been enabled for his account yet, and he keeps using chat and Cowork separately until it is.

The unified experience is offered on Pro, Max, and Ultra plans on web, desktop, and mobile, where there are no settings to enable. On Team and Enterprise plans, it requires **Chat and Cowork unified** to be turned on.